Nothing gets revoked until the replacement is proven, when an MCP tunnel install in Claude Enterprise has lost its stored certificate authority (CA) and setup has added a new one. You begin by serving the new certificate. Next, an Owner compares the install's CA fingerprint with the added CA, and you run a tool call test. Only after a pass do the old CA and the setup token get revoked. These three steps are the "Switch to a CA that setup added" repair, which research preview tunnels can use from release 3.0.0.